**Registration endpoint (optional)** shares a URL restriction with **Token endpoint** in **Tunnel OAuth configuration**, the connector setting that holds OAuth URLs for an MCP server reached through an MCP tunnel in Claude Enterprise. Each field takes one of two kinds of `https://` URL. The first is a URL under `tunnel.anthropic.com`. The second is a public URL that Claude can reach and whose scheme, host, and port all match **Authorization endpoint**. Other URLs aren't accepted, because these two addresses receive the token exchange and the client credentials from Claude.